Picking the `model` for an agent that works with GitHub in Claude Managed Agents (beta) means choosing from five families. Opus has seven supported IDs: `claude-opus-5-6`, `claude-opus-5-5`, `claude-opus-5`, `claude-opus-4-8`, `claude-opus-4-7`, `claude-opus-4-6` and `claude-opus-4-5-20251101`. Sonnet has four: `claude-sonnet-5-6`, `claude-sonnet-5-5`, `claude-sonnet-5` and `claude-sonnet-4-6`. Mythos also has four: `claude-mythos-5-2`, `claude-mythos-5-1`, `claude-mythos-5` and `claude-mythos-preview`. Fable contributes `claude-fable-5-2`, `claude-fable-5-1` and `claude-fable-5`, and Haiku contributes `claude-haiku-5-5` and `claude-haiku-4-5-20251001`.